Omar copied a command line for Claude from a colleague's older project into his own pipeline. He isn't sure that every option in it still applies, and he has been deleting options one at a time and rerunning the job to find out.

There is a quicker way. In Claude Code for GitLab CI/CD, a beta integration maintained by GitLab, the exact flags and parameters may vary by version of `@anthropic-ai/claude-code`. Running `claude --help` in the job shows the supported options:

```yaml
script:
  - claude --help
```

Because the command runs inside the job, the list comes from the version installed there, which may not match the one his colleague used. Omar can compare the output with the flags he copied, such as `-p`, `--max-turns` and `--allowedTools`, and then adjust his command.